When work in a claude.ai project wraps up, the choice between archiving and deleting decides whether code can still reach the project's cost labels. Archive it, and your systems go on reading and setting labels such as `team` as before. Delete it, and read and write requests for those labels get `404`. The labels are project tags, and the requests go to the project tag endpoints of the Admin API, in beta for Claude Enterprise organizations that are eligible.